**What does Bash sandboxing in Claude Code actually do? Is it just Claude promising to behave?**

No, it doesn't rest on a promise from Claude. Bash sandboxing is a Claude Code feature in which your operating system enforces limits on the shell commands that Claude runs. Two things are restricted: the places where those commands can write files, and the network hosts they can reach. A host is a website or server named by its domain, such as `example.com`. The limits apply to commands running inside the sandbox, so anything that runs outside it, such as Claude's Read tool, hooks, or MCP servers, isn't bound by them.